Setting `forceLoginOrgUUID` alone does not stop unlisted organizations from using Claude Console sign-in in a third-party (3P) Claude Desktop deployment on v5.11492.0: they still get in, and a warning is logged. The previously announced block on them came to depend on a separate key in that release, dated 2026-11-12. The key is `enforceConsoleSignInOrgList`, which works only from a device profile. Add your own Console organization's ID to the list before turning it on, since only listed organizations can then sign in that way.